A newsroom developer has caption text from Zoom press briefings as wide strings, while the rest of her Windows tool writes UTF-8 through `std::cout`. She needs a conversion step.

The Zoom plugin's Windows Meeting SDK captions example (anthropics/knowledge-work-plugins) includes a helper, `wstringToUtf8`, that encodes by hand, one `wchar_t` at a time. A value below 0x80 becomes a single byte. A value below 0x800 becomes two bytes, with lead `0xC0` and continuation `0x80`. Every other value becomes three bytes: lead `0xE0` and two `0x80` continuation bytes carrying 6 bits each.

```cpp
std::string utf8Str;
for (wchar_t wchar : wstr) {
    if (wchar < 0x80) {
        utf8Str += static_cast<char>(wchar);
    } else if (wchar < 0x800) {
        utf8Str += static_cast<char>(0xC0 | ((wchar >> 6) & 0x1F));
        utf8Str += static_cast<char>(0x80 | (wchar & 0x3F));
    } else {
        utf8Str += static_cast<char>(0xE0 | ((wchar >> 12) & 0x0F));
        utf8Str += static_cast<char>(0x80 | ((wchar >> 6) & 0x3F));
        utf8Str += static_cast<char>(0x80 | (wchar & 0x3F));
    }
}
return utf8Str;
```